**Our architect asked where the Claude classifier sits relative to the helpdesk, and I had no answer. What are the options?**

There are two designs for fitting a Claude-based ticket routing script into the architecture of your overall routing system, and proper integration means choosing between them. In a push-based design, the support ticket system starts the work by sending a webhook event to your routing service. In a pull-based design, your own code retrieves the latest tickets on a schedule and routes them at that moment. Push is more web-scalable but needs a public endpoint, while pull is easier to implement but sensitive to how often it runs. Both require wrapping the script in a service, and the APIs of your ticketing system determine the choice.